Using Claude on Microsoft Foundry from Ruby takes a resource and a credential. Both can come from the environment, as `ANTHROPIC_FOUNDRY_RESOURCE` and `ANTHROPIC_FOUNDRY_API_KEY`. They can also be constructor arguments: `resource:` together with `api_key:`, or together with `azure_ad_token_provider:` when authenticating through Microsoft Entra ID. The Anthropic Ruby SDK class that accepts these settings is `Anthropic::FoundryClient`, included in the main `anthropic` gem.

```ruby
# With both Foundry environment variables set
client = Anthropic::FoundryClient.new
```